**Q: Our usual agent stack is a vector DB, a keyword engine, a graph store and an operational database. Why does the Claude Managed Agents fraud-review recipe put everything in MongoDB?**

The argument in the MongoDB Atlas cookbook for Claude Managed Agents is about seams. Each boundary between two systems is another integration, another credential, and another place where the agent's view of the world can drift. The recipe therefore replaces those three or four systems with one MongoDB cluster, one query language and one connection through `pymongo`, the Python driver. Semantic search, keyword search, hybrid search and graph traversal all run on that one engine. The documents being searched are also the documents the agent reads, writes and persists its decisions to.